While fetching his company's Claude groups in batches, a backend developer noticed that the continuation value looked like encoded text. He started decoding it and building his own values to jump ahead in the list.

That workaround should go. The Claude API's List Compliance Groups endpoint, `GET /v1/compliance/groups`, has an optional `page` query parameter that takes the token from a previous response's `next_page` field and returns the next page of results. The token is opaque: clients should treat it as a plain string and never parse or interpret it, because its format may change without notice.

His code should store `next_page` unchanged and pass it back as `page`:

```bash
curl -G https://api.anthropic.com/v1/compliance/groups \
    --data-urlencode "page=$NEXT_PAGE" \
    -H 'anthropic-version: 2026-10-21' \
    -H "Authorization: Bearer $ANTHROPIC_COMPLIANCE_API_KEY"
```

Here `$NEXT_PAGE` holds the value received in the prior response.